**When External Storage deletes immediately in the Claude API**

Three kinds of External Storage (buckets registered from an organization's own cloud account) can be deleted right away in the Claude API: storage pending configuration, available storage, and active storage that was never attached. There is one exception, which is storage listed by an Enterprise Frontier Safeguards workspace policy. For any other storage the response is a 400 explaining the next step. These rules govern `DELETE /v1/organizations/external_storage/{external_storage_id}`, the endpoint that the beta reference calls Delete External Storage.